A pub-quiz app keeps its questions in a .csv file and its hosting tips in a .md file. The developer wants Claude to proofread the questions now and chart team scores later. Those are two different jobs on Claude Platform.

For reading, a file that is already plain text can reach Claude in two ways. The app can read it and put its contents directly in the message, or upload it through the Files API with the content type explicitly set to `text/plain` and reference it in a `document` block. The Python upload looks like this:

```python
uploaded = client.files.upload(
    file=("questions.csv", open("questions.csv", "rb"), "text/plain"),
)
```

For charting scores, the dataset should be analyzed rather than read as text. Upload it for the code execution tool and reference it with a `container_upload` block:

```json
{ "type": "container_upload", "file_id": "file_011CNha8iCJcU1wXNR6q4V8w" }
```